Export links from Omar's analytics product open fine in his browser. The link forwards to a regional server, and a "verify you are human" check guards the site. When his Claude connector returns the same link for a user's report, no file comes through.

Omar is using file transfers, the experimental MCP extension `io.modelcontextprotocol/files`, where a target is the object that tells Claude where to send or get one file. The storage has to answer at the target's URL directly, because a redirect fails the transfer. Nothing may stand in front of that URL either: no sign-in page, no bot challenge, and no filter on `User-Agent` or source address. Omar should put the final storage address in the target, on a host that Anthropic has approved for his listing, and remove the human check from it. These rules hold for upload targets and download targets alike.